An operating partner has inherited a freshly acquired packaging manufacturer and needs to know where planning should begin and in what order it should run. The value-creation-plan skill in the private-equity plugin of Anthropic's anthropics/financial-services repository gives Claude a six-step workflow: baseline assessment, value creation levers, EBITDA bridge, 100-day plan, KPI dashboard and output.

Step 1, the baseline assessment, exists to understand the starting point. It covers five areas:

- current revenue, EBITDA and margins
- organizational structure and capabilities
- key operational metrics by function
- management team strengths and gaps
- quick wins already identified during diligence

For the packaging company, the partner would gather this material first. The later steps then map the levers to a bridge from current to target EBITDA (earnings before interest, taxes, depreciation and amortization), prioritize the first 100 days, define tracking metrics and assemble the deliverables.